The Platform Zero Data Retention terms have wide effects on Claude Models on Google Cloud (Google managed). Zero data retention (ZDR) there can cover every project linked to your company, including projects that you or Anthropic link after you accept. It might reach models that your terms don't cover, and a project's data retention setting in Google Cloud might not stop it. You can't undo ZDR on this platform, and your Anthropic account team might be unable to as well.